**Is it fair to say Carpenter's advice is to set up knowledge capture early and hand over autonomy gradually?**

That matches what he said. Michael Carpenter, the Twilio Director of Product behind the Feature Factory, tells people starting a first serious Claude Code project to document what burns them and automate what they forget. He recommends building the flywheel, his term for a system that captures learnings as work happens, before it is needed, since that system has to be lower-friction than the discipline it replaces. On autonomy, his phrase is "Graduate trust with evidence, not hope." That means starting supervised and increasing autonomy one step at a time, with evidence at every stage from "approve everything" to "run headless."